While debugging an intermittent problem, Ingrid wants to see what came back over HTTP, headers included, and not only the parsed message object. Her C# service uses the Foundry client, and she has been routing traffic through a local proxy just to look.

Raw response access in the Anthropic C# SDK removes the need for that proxy. Version 12.2.0, released on 2026-01-14, added support for accessing raw responses, including `WithRawResponse` in the Foundry client. The same release added helper functions for raw messages and strong naming, the .NET practice of signing an assembly. Version 12.4.0 (2026-02-05) then added common response headers to `HttpResponse`. Ingrid's Foundry code can use `WithRawResponse` from 12.2.0 onward. Since headers are what she cares about most, she upgrades to 12.4.0 or later.